**Process steps in a sales analysis prompt**

Process steps, meaning specific steps that a prompt gives Claude to follow, suit analytical questions with several possible causes. Claude Academy's Claude with Amazon Bedrock course uses the example of asking why a sales team's numbers dropped 30% last quarter. The steps ensure that Claude examines market conditions, individual performance, organizational changes and customer feedback, so that it does not jump to the first obvious explanation.